Nobody at a hotel concierge service wants to experiment on live guests, yet the team needs to learn whether real conversations on Claude Fable 5.1 get altered between turns.

The Claude API has a zero-risk way to look. Preserved thinking checks each replayed `thinking` block against the system prompt, tools and messages before it. Send the beta header `anthropic-beta: thinking-binding-controls-2026-08-01` and leave `thinking.block_binding` unset. The header alone does not turn enforcement on and does not change what the model receives.

On a request that gets no error, the API records the check and lists each failing block in the response's `input_transformations` array as a `thinking_mismatch_allowed` entry, with a `path` into `messages` and the reason `prefix_binding_mismatch`. Such a block reached the model unchanged and was billed. Measuring what enforcement costs is a separate step that requires setting the field.